**Q: Daily-brief quickstart: what's in `scripts/`?**

The daily-brief quickstart in anthropics/claude-quickstarts, a scheduled Claude Managed Agents app, has four helper scripts. `scripts/run.sh` starts a run immediately, shows what happened and prints what the run cost. `scripts/seed-preferences.sh` writes your `preferences.md` into the preferences store:

```bash
scripts/seed-preferences.sh preferences.md
```

After testing, `scripts/reset-state.sh` empties the state store, where the agent keeps its own records, so the first real run starts clean. When you are done with the quickstart, `scripts/teardown.sh` removes all six resources that `agents/setup.sh` created.